**A colleague's Claude Managed Agents script has `"amount": "2500"` in the session budget. Did they just authorize two and a half thousand dollars?**

They set a cap of $25.00. The `amount` is an integer string counted in cents, so `"2500"` means twenty-five dollars and `"500"` would mean five. The full field in the CreateSession body is:

```json
"budget": {
  "type": "limit",
  "max_list_cost": { "amount": "2500", "currency": "USD" }
}
```

This budget is a hard cap on the session's list-priced spend, and `USD` is the only currency. It is optional, but it has to be set when the session is created. A session update can change or remove it later and can never add one. Managed Agents is in beta, so the request carries `anthropic-beta: managed-agents-2026-04-01`.